The repository-specific "Don't report these" list in `REVIEW.md` of anthropics/anthropic-sdk-go (the Anthropic SDK for Go) has five entries. An exported `Reset…ForTest` hook is exempt, since its name says it is for tests. Platform translation or request signing middleware that reads every request is exempt, and so are unknown keys dropped by a caller's own `json.Unmarshal` into a param type. The list ends with a `context.Context` field on a type whose `Next` takes no context, such as `WorkPoller`, and `panic(err)` on a failed call in `examples/`.